Sensitive values and write-only arguments are separate protections in the Anthropic Terraform provider (beta), and they cover different ground.

| Mechanism | Shown in plan output | Stored in state |
| --- | --- | --- |
| Marked as sensitive | No | Yes |
| Write-only argument | No | No |

A sensitive marking only hides the value from plans. A write-only argument, such as `token_wo` on `anthropic_beta_vault_credential`, is sent to the API and stored in neither place.